A DevOps engineer has teardown commands that compute the folder to delete at run time. Claude Code keeps treating them as critical-path removals, its term for an `rm` or `rmdir` aimed at a protected directory such as the root, home or working directory. They share the shape of this command:

```bash
rm -rf "$(pwd)"
```

When an `rm` is recursive and its target is only the output of a command substitution, Claude Code can't check the target before the command runs, so it counts the target as a critical path.

She can turn off this particular check by setting a variable in the environment that launches Claude Code:

```bash
CLAUDE_CODE_DISABLE_SUBSTITUTION_RM_PROMPT=1 claude
```

The variable concerns targets that are only command substitution output. A command that goes unflagged can be approved with no prompt by an allow rule, `bypassPermissions` mode or the sandbox's auto-allow mode.